**Q: So leaving `filter` off `read_page` is the same as passing "all", right? That's how I coded it.**

They're different, and your code should treat them separately. In Claude's browser use tool (`browser_toolset_20260801`), `read_page` returns the page's accessibility tree as text, and `filter` has three cases:

- **Omitted:** every visible element.
- **`"interactive"`:** only the visible elements that are interactive.
- **`"all"`:** elements outside the viewport as well.

The default is therefore limited to what's visible. A link far down a long page appears only in response to an input like this one:

```json
{ "filter": "all" }
```

The API doesn't apply this filtering. Your application runs the browser and builds the result, so following the convention is up to your `read_page` handler.